A furniture retailer's shopping assistant runs on Claude, and the retailer holds the retained data in its own Amazon S3 bucket. CloudTrail data events show object versions under `media/` being permanently deleted, and the on-call developer suspects a rogue script.

The role named in those events settles it. In the Enterprise Frontier Safeguards (EFS) CloudFormation template, `anthropic-efs-${RoleDigest}-media-erasure` (with the stack's 20-character `RoleDigest`) serves Anthropic's media purge, under the source identity `anthropic-efs-purge`. Its policy has two statements:

- `ListMediaVersions` allows `s3:ListBucketVersions` when `s3:prefix` matches `media/*` or `safeguards-data/media/*`.
- `HardDeleteMediaVersions` allows `s3:DeleteObjectVersion` on objects under those two folders.

The role can do nothing more: it has no grant to get or write objects, no KMS permission, and no reach into `slab/`. If the events name this role and identity, the deletes are the media purge working within its policy, and the developer should leave the role as deployed.